**Q: Can you show me a Python example of a Claude prompt with labeled sections, where my app fills in the documents?**

An f-string works for this, with one pair of XML tags (labels in angle brackets) for each part. This example comes from an online shop's app on Claude Platform:

```python
prompt = f"""<instructions>
Summarize the new text of our returns policy in two sentences
for the help center. The old text is there for background.
</instructions>

<old_policy>
{old_policy}
</old_policy>

<new_policy>
{new_policy}
</new_policy>"""
```

The prompt has three parts: the instructions, the old policy and the new policy. Before sending it, the app replaces `{old_policy}` and `{new_policy}` with the text of the two policies. The names in curly braces are placeholders that get filled in, while the names in angle brackets stay in the prompt for Claude to read.